**Q: My customer came back and I started a fresh session. Do I have to paste their old conversation in so the agent knows them?**

No. In Claude Managed Agents (public beta), memory carries over when a brand new session attaches the same memory store, a set of files mounted under `/mnt/memory/`, through `resources`. With the Python SDK, and existing `agent`, `environment` and `store` objects:

```python
session_two = client.beta.sessions.create(
    agent={"type": "agent", "id": agent.id, "version": agent.version},
    environment_id=environment.id,
    resources=[{
        "type": "memory_store",
        "memory_store_id": store.id,
        "access": "read_write",
        "instructions": "This customer's personal preferences.",
    }],
)
```

In the Claude Cookbook shopping-assistant example published April 24, 2026, whose default model is `claude-sonnet-4-6`, a returning customer only asked for a work bag. The agent read `/mnt/memory/shopper-preferences/` first, then recommended vegan-leather, earth-tone bags under $200, preferences that the customer had stated in the earlier session.